**Q: We have a big existing customer base to migrate onto Claude user profiles. Is there a cap on how many profiles we can have, and can I create them all in one go?**

There's no ceiling on the total: your organization can hold as many user profiles as it needs. A user profile is the opaque ID that a platform building on Claude creates for each end customer and sends with that customer's requests. The constraint is on speed, since profile creation is rate limited. Before you create profiles for a large number of customers you already have, get in touch with your account team about the migration.